"It's too large. Make it smaller." is the message that the move check card in standalone Claude Design shows when a whole design system is too large to move to Claude. It appears instead of a list of files. The fix is to remove files that aren't needed and check again. The uploads folder often contains duplicate files, which makes it an easy place to begin trimming.